A new hire at a studio on the Team plan wants Claude to walk through the signup flow of the company's desktop app. Her teammates do this from their terminals every day. She has macOS 14, a claude.ai login and Claude Code newer than v2.1.336, yet her `/mcp` list lacks the entry they use.

That entry is `computer-use`, the built-in server for computer use in the Claude Code CLI, which is in public beta on Team and Enterprise plans. On those plans it depends on an Owner having turned computer use on for the organization. Her steps are:

1. Ask an Owner to confirm that she has access.
2. Start a new Claude Code session and run `/mcp`.
3. If `computer-use` is still missing, start another session and check again.